A support engineer for a music-lesson app keeps receiving reports that students cannot be heard, or that sound comes out somewhere unexpected, during Zoom calls embedded in the iPhone app. The reports give him little to work from, and he asks the developers what they could build in to help.

The Meeting SDK iOS Guide, part of the partner-built Zoom plugin for Claude, names two things in the fourth item of its practical guidance: "Add explicit permission and audio route diagnostics." Permission diagnostics concern what the app has been allowed to use, and audio route diagnostics concern the path that sound is taking. The guide asks for both to be explicit, as something the team adds on purpose to its iOS Meeting SDK integration.

His request to the developers therefore has two parts: one diagnostic for permissions and one for audio routes.